**Detecting a lost remote transport from the exit code**

A script can tell from a non-zero exit code and a message on stderr that a headless session lost its remote transport for good. The triggers are a 401, 403 or 404, and a WebSocket that closes permanently. Earlier versions ended these sessions with status 0 and no diagnostic. Release 0.3.142 of the Claude Agent SDK for TypeScript introduced the new behavior, which applies to headless sessions started with `--sdk-url`.